**Why the Claude Security GitHub Action sometimes provides no SARIF report**

The Claude Security GitHub Action does not hand a report to the code scanning steps after every run. These are the two optional steps that find `CLAUDE-SECURITY-RESULTS.sarif` and upload it to GitHub. After some scans whose own records show a gap, they get no report. The reason is that a code scanning alert can close because a later scan did not report it again. The job's log says why the report is missing.